A spreadsheet at a dental-supplies wholesaler lists thirty Claude keys, and the column headed "belongs to" is mostly guesswork. The developer who inherited it wants to know which keys act as a person, which act as automation, and which act as neither.

Claude Platform's Admin API answers this through `principal`, a field on every listed API key that names the identity the key acts as. A personal key shows `"type": "user_actor"` together with a `user_id` beginning `user_`. A service account key shows `"type": "service_account_actor"` with a `service_account_id` beginning `svac_`; service accounts are non-human identities. When `principal` is `null`, the key is a workspace key.

The Python SDK can fill the column directly:

```python
import anthropic

client = anthropic.Anthropic()

for api_key in client.organization.api_keys.list(limit=10):
    print(api_key.id, api_key.name, api_key.principal)
```

This default client takes an Admin API key from `ANTHROPIC_API_KEY` or an access token from `ANTHROPIC_AUTH_TOKEN`.